**Worked example: three @Claude identity profiles and one session**

An identity profile is a named bundle of policy for @Claude, the agent that answers `@Claude` tags in a connected chat surface. This example follows the rules described in the `config-guide` skill of the claude-tag-troubleshoot plugin. The profile and repository labels are illustrative.

**Setup.** Profiles are bound to scopes, of which there are three kinds: the organization, a workspace agent scope, and a channel agent scope. Binding is many-to-many, so a profile may be bound to several scopes and a scope may carry several profiles. Suppose these bindings exist:

| Profile | Bound to | GitHub grant |
|---|---|---|
| A | organization | read on repository X |
| B | workspace agent scope | read on repository Y |
| C | channel agent scope | read and write on repository Z |

**Session start.** A session begins whose resolution chain (settings inherit from organization → workspace → channel) includes all three scopes. Every profile bound to any scope in that chain is applied, additively, so A, B and C all take effect.

**Result.** A profile can grant read access, and optionally write access, to specific GitHub repositories, and the effective set is the union across all applicable profiles. The session can therefore read X, Y and Z and write to Z.

**An attempt to narrow access.** Profile C does not list repository X, yet the session can still read X. Profiles only add capabilities, and a profile bound to a channel agent scope cannot remove something that an org-level profile already granted.